At an events agency, Slack channels are created, deleted, and recreated for each client. Olu, who looks after the gateway, is tired of editing the list of allowed Claude agents every week.

Claude Tag's federated agent access doesn't require a list of exact subjects, the token values that identify agents. Recreating a channel creates a new agent, so pinned subjects go stale. When keeping the list current isn't practical, the gateway can instead accept every subject that starts with the organization's **Subject prefix**:

```
wimse://identity.anthropic.com/org/<your organization ID>/agent/
```

This is the minimum form of the subject check, and the match includes the final `/agent/`. Olu runs the sample gateway, so he sets this up with an `organization_principals` entry in `config.yaml`.